A network maintenance window will cut an office's outside access over a weekend, and Arun, the systems administrator, needs to tell developers how long Claude Code will keep following company policy.

For server-managed settings, which Owners on Team and Enterprise plans configure in the claude.ai console, Claude Code keeps a cached copy on each machine. Administrators should plan for that cache to expire 24 hours after the last successful fetch. If the startup fetch fails before expiry, Claude Code warns in interactive sessions and in Claude Desktop's Code tab that the cached policy is in effect. Values withheld at startup, such as a cached `managedMcpServers` block, stay withheld until a fetch succeeds.

Arun should count 24 hours from each machine's last successful fetch. After that, a developer on a saved Team or Enterprise claude.ai login usually can't start a session.